`cma-backup.agekey` and `cma-backup.agepub` are the two halves of the `age` encryption key pair that protects database backups during an upgrade of self-hosted Claude Managed Agents. The first file is the private key. Store it apart from your backups, and don't lose it, because no restore is possible without it. The second file is the public key. It stays in your current directory, because the backup command on both Kubernetes and Docker Compose loads it by a relative name:

```bash
age -r "$(cat cma-backup.agepub)"
```